# Decision guide: which agent version should a Terraform deployment run?

In the Anthropic Terraform provider (public beta), the `anthropic_beta_deployment` resource binds a Claude Managed Agents agent to what it needs to run autonomously. The version it deploys is controlled by one optional number, `version`, which sits next to the string `id` inside a required inner `agent` object. That object is itself nested in the required `agent` argument, so the attribute's path is `agent.agent.version`.

**You want the newest version as of today.** Leave `version` out. The deployment pins the latest version when it is created.

```terraform
agent = { agent = { id = "agent_011CZkYpogX7uDKUyvBTophP" } }
```

**You want one particular version.** Put its number in `version`, which names the agent version to deploy.

**You want the deployment to follow the agent as new versions appear.** Set `agent.agent.version` to the agent's `version`. Omitting the attribute does not do this, because the latest version is pinned only at two moments: creation, and a change of `id`.

**You are pointing the deployment at a different agent.** With `version` omitted, changing `id` makes the deployment pin the latest version at that time. The agent must exist and must not be archived.

**You set `version` earlier and are about to delete the line.** Removal keeps the current version. It is not a way to move the deployment forward.

| Action on `agent.agent` | Version deployed |
|---|---|
| Omit `version` at creation | Latest at creation, pinned |
| Omit `version`, change `id` | Latest at the change, pinned |
| Remove `version` | Current version stays |
| Set to the agent's `version` | Follows new versions |